`crm-insights` is one of the skills in Windsor.ai for CRM, a Claude marketplace plugin. Its description uses four verbs for what it does with customer relationship management (CRM) performance: report, rank, compare and trend. The skill works through Windsor.ai and spans all six CRMs that the plugin covers, namely HubSpot, Salesforce, Pipedrive, GoHighLevel, Zoho CRM and ActiveCampaign.